**Moving a hook to a settings file for Claude Code's auto mode**

A settings file is where a trusted hook goes when its `"allow"` should count in auto mode. Claude Code v2.1.345 or later ignores that answer from `PreToolUse` and `PermissionRequest` hooks in skills, commands, and subagents, and moving the hook to a settings file lifts the limit. Where an organization blocks your own hooks, ask an administrator to add it to managed settings. The move has a cost: the hook then fires on matching calls even when its skill, command, or subagent isn't active, and an allowed call can skip the classifier that reviews actions in auto mode.